Lena is adding pre-connection server lookup to her Model Context Protocol (MCP) client. She noticed a commit hash in the proposal and pinned her implementation to it, assuming that the reviewed version is the one to build against.

That pin is the wrong target. SEP-2127 (created 2026-01-21), which charters MCP Server Cards (static documents describing remote MCP servers), names snapshot `526201bb` of the `experimental-ext-server-card` repository only to capture the contract considered during review. Now that the proposal is Final, implementers should follow the current, versioned extension specification rather than that historical snapshot.

Tracking the current version comes with a defined stability rule. Under SEP-2133, extension maintainers may evolve the specification independently, but they must preserve backward compatibility, and breaking changes require a new extension identifier. Lena drops the pin and implements the current specification.